**Before deploying a script-based Skill to the Claude API**

Nothing can be installed at runtime when an Agent Skill executes on the Claude API, so every library that its scripts use has to be available already. An author checks this by looking up each required package in the documentation for the code execution tool. The author also writes those required packages down inside the Skill itself, and the file that should carry the list is the Skill's main instruction file, `SKILL.md`.